The studio manager at a small sign-making shop is preparing a colleague's computer so that Claude can work with their design software. He asks how the connection knows who the user is and who looks after the sign-in.

For the Affinity MCP server, which connects Claude to Affinity, the answer is the desktop app. The server handles authentication, meaning the check of the user's identity, through the Affinity by Canva desktop app. Canva manages that authentication when the user is logged into the desktop app.

In practice, the colleague should be logged into Affinity by Canva on that computer. The server's configuration options are under Settings in the same app, and the server is only active while both Claude desktop and Affinity are running.